**Q: Since 20.12914.0 every memory note gets scanned for injected instructions, so imported notes are vetted too, correct?**

That's not correct. In Claude Desktop 20.12914.0 or later on third-party (3P), the check for planted instructions runs before Claude saves a memory note in the Claude tab, using a Claude model on your inference provider. Three kinds of content fall outside it: notes that users type themselves, imported notes, and the memory of Code sessions. An imported note therefore doesn't go through this check. Even covered notes can be saved unchecked if the check takes more than 10 seconds or the provider returns an error, unless `skillScanningEnabled` is `true`.